A Claude model sometimes refuses after producing part of an answer and running server tools. The Messages API's fallback credit beta (`fallback-credit-2026-07-01`) lets a second model pick up where that answer stopped, without repeating the server tools that already ran. The retry carries the refusal's token and ends its `messages` with one assistant message holding the refused `content`. Whether a given refusal permits this is shown by a flag in `stop_details`, which must be `true`: `fallback_has_prefill_claim`.